# Worked example: from a `*.ghe.com` organization to a weekly routine in Claude Tag

Priya administers Claude Tag for a company whose GitHub organization has an address matching `*.ghe.com`. One team wants Claude to handle pull requests in its channel and to run a weekly summary of CI results.

**Registering the host.** The address tells Priya that the company uses GitHub Enterprise Cloud with Data Residency. Claude Tag registers such organizations just as it registers a GitHub Enterprise Server host, so she takes the Enterprise Server route.

**Granting the repository.** Claude Tag makes a repository available in a channel through a bundle, which holds repository grants and is added to workspaces and channels. Now that the host is registered, the dialog for adding a repository to a bundle shows a picker labeled **GitHub instance**. Priya chooses the company's host in it, grants the team's repository, and adds the bundle to the team's channel.

**Testing interactively.** A developer names the repository in the first message of a task. Claude clones it, because a grant makes a repository available but doesn't check it out into a session.

**Scheduling the summary.** The team lead asks Priya which GitHub credential the weekly job requires. It requires no new one. Routines, the scheduled jobs in Claude Tag, rely on the same GitHub connection as the interactive requests, so Priya has no additional GitHub configuration to do.